Whether a Claude API request in a Linked billing integration needs a beta header depends on one thing: the presence of `billing_policy`. A request that includes `billing_policy` must carry the header, and a request without it can leave the header off. Linked billing, through which customers pay for a product's Claude usage from their own Claude organization, is still in beta, and the header value to send is `user-profiles-billing-2026-10-01`.